**My plan is a Go integration test that creates a ClaudeTag bundle, lists bundles, then deletes the one it made. Which methods do I need?**

The first two steps have methods, and the third does not. In the Anthropic Go SDK, the beta service `client.Beta.Organization.ClaudeTag.Bundles` has `New`, `Get`, `Update` and `List`, but no `Delete`.

```go
var newParams anthropic.BetaOrganizationClaudeTagBundleNewParams
// fill in newParams here
bundle, err := client.Beta.Organization.ClaudeTag.Bundles.New(ctx, newParams)

var listParams anthropic.BetaOrganizationClaudeTagBundleListParams
page, err := client.Beta.Organization.ClaudeTag.Bundles.List(ctx, listParams)
```

`New` calls POST /v1/organizations/claude_tag/bundles and returns `*anthropic.BetaClaudeTagBundle`. `List` calls GET on the same path and returns `*pagination.PageCursor[anthropic.BetaClaudeTagBundle]`, a cursor-paginated page. Your test's cleanup step can't rely on a `Bundles.Delete` call.